# Pre-release checklist: a hand-written streaming tool loop for the Claude API in Python

Run through these items before shipping code that calls `client.messages.stream(...)` with tools and manages the turns itself.

**1. The manual loop is justified.** Write the loop by hand only if two things are true: the application does not use the SDK's tool runner, and it needs per-token streaming together with tools. The tool runner can stream too, so streaming alone does not require a manual loop.

**2. Every user-defined tool opts in to eager input streaming.** Each tool definition carries the flag that streams its input as it is generated:

```python
tools = [
    {
        "name": "write_file",
        "description": "Write text to a file at the given path",
        "eager_input_streaming": True,
        "input_schema": {
            "type": "object",
            "properties": {
                "path": {"type": "string"},
                "contents": {"type": "string"},
            },
            "required": ["path", "contents"],
        },
    }
]
```

**3. The application validates inputs itself.** Turning the flag on means the server no longer checks the input. The Python SDK parses tool input tolerantly, and malformed JSON can come back as an object that was truncated without any error. Validate the parsed input before the tool executes.

**4. Cut-off inputs are detected.** When a tool input is truncated, the same parser returns a partial object. Test `stop_reason == "max_tokens"` on the final message to catch this case.

**5. File paths are confined.** A `path` that passes the schema above is a string, and that is all the schema establishes. Claude generated the value, so treat it as untrusted output and confine it to a project root before anything is written.